"Where do I actually list who my agent can hand work to?" asks a Python developer whose fishing-charter directory needs several harbors researched at once.

In Claude Managed Agents (beta), that list is called the roster. It is the `predefined_agents` list inside `subagents`, which lives in the `multiagent` block passed to `client.beta.agents.create`. The smallest useful roster holds one entry, `{"type": "self"}`, which lets the coordinator delegate to copies of itself:

```python
agent = client.beta.agents.create(
    name="Charter researcher",
    model="claude-opus-5-6",
    system="Delegate each harbor to a copy of yourself and combine the reports. When dozens of sources need reading, start a workflow run.",
    multiagent={"type": "multiagent_20261001",
                "subagents": {"type": "enabled", "predefined_agents": [{"type": "self"}]},
                "workflows": {"type": "enabled"}},
)
```

`workflows` sits beside `subagents` and keeps dynamic workflows on, which is why the prompt mentions a run. The SDK sets the `managed-agents-2026-04-01` beta header automatically, and multiagent needs no additional header.